**Without any beta header, how can I remind Claude of a rule after each tool call and not wreck the Claude API prompt cache?**

Add the reminder as a text block in the user message, placed after the `tool_result` blocks, and leave it there on all later requests. The harmful habit is inject-then-delete: adding a reminder for one request and removing it on the next. Deleting it alters message content that was already sent, so the earlier prompt is no longer a prefix of the new one and the cache is invalidated from that position. Keeping every earlier copy leaves the history unchanged. Models that support mid-conversation system messages also offer a turn-scoped `clear_at: "next_user_message"` system message, behind `mid-conversation-system-clear-at-2026-08-21`, which likewise stays in the transcript.